**`CLAUDE_CODE_ENABLE_GATEWAY_MODEL_DISCOVERY=1`**

`CLAUDE_CODE_ENABLE_GATEWAY_MODEL_DISCOVERY=1` lets Claude Code populate its `/model` picker from an LLM gateway's `/v1/models` endpoint. It applies to LLM gateway deployments. Because discovery can supply the entries, `ANTHROPIC_CUSTOM_MODEL_OPTION`, which adds a single custom entry to the picker, is needed in only two situations: discovery is disabled, or discovery doesn't return the model that you want.